**Worked example: routing a messy ticket with Claude**

Consider a support team that uses Claude to classify tickets by user intent, meaning what the customer is asking for. It has adopted twelve example categories: account management, compliance and legal, emergency support, feedback, integration and API, order-related, product information, security concerns, service request, technical issue, training and education, and user guidance. Every category has subcategories.

This ticket arrives:

> "Export freezes every time since the update. Am I doing it wrong? Honestly a progress bar would be nice too."

Three labels are plausible:

| Category | Subcategory | Supporting text |
|---|---|---|
| Technical issue | Software bug | The export freezes |
| User guidance | Troubleshooting guidance | "Am I doing it wrong?" |
| Feedback | Feature requests | The progress bar |

The ticket is unstructured text, the kind that traditional machine learning (ML) models often handle poorly and that demands extensive feature engineering. Claude does not rely on strict ontological structures. It judges content and context, such as the fact that the freezing began after an update.

The ticket is also ambiguous. Traditional ML systems frequently mislabel input like this or default to a catch-all category. Claude's reading of nuance can potentially leave fewer such tickets needing manual intervention.

The team also asks Claude for a short explanation with each label. An illustrative result is "Technical issue, software bug: the main complaint is a freeze that started after an update." Many traditional models offer little insight of this sort. With the reason visible, the team has grounds to trust the routing, and it can adjust the automation if it would rather send such tickets to user guidance.